The `supplier-quote-request` skill in Claude for Manufacturing tells Claude where to read a drawing's revision: "Read the title block, not the filename." Its reasoning is that a filename records only what somebody typed, while the title block on the drawing states what the drawing is. The skill illustrates the point with the name `4471-B-RevC-final-v2.pdf`, and its checklist puts the warning in two words: "Filenames lie."